# Before and After Grant Guardian: A Comparison

Grant Guardian is a tool built with Claude by the Patrick J. McGovern Foundation (PJMF) for financial due diligence, the review of nonprofit finances that precedes a grant. The table contrasts earlier practice with the results reported in the Claude Enterprise case study on the foundation.

| Aspect | Before | With Grant Guardian |
|---|---|---|
| Extracting figures | PJMF staff were trained to pull specific financial metrics in an Excel-based process. | Claude extracts key metrics from financial materials in any format. |
| Organizing results | Spreadsheet processes were inefficient and prone to manual error. | Metrics are arranged in standardized profiles matching each funder's criteria and values. |
| Staff time | Hours went to transcribing and cross-checking documents. | That manual work was eliminated. |
| Consistency | Edge cases called for individual judgment. | Evaluation standards became consistent across all grant reviews. |
| Burden on applicants | Nonprofits spent hours reformatting documents. | Nonprofits are not required to reformat their materials. |

Nick Cain, PJMF's Vice President of Strategy & Innovation, illustrated the consistency problem with staff who noticed that a date cutoff differed and adjusted the number with back-of-the-envelope math. "That was reasonable, but the next person wouldn't necessarily make the same decision," he said.

Another grant maker reported a similar contrast. Sabra Williams, IT Manager at the United Way of Greater Philadelphia and Southern New Jersey, said her organization used to depend on volunteers and consultants because its internal team could not carry the portfolio's entire due diligence workload alone. With Grant Guardian, she said, the team handled the work quickly itself, saving significant time and money and freeing up time across the entire staff.